**Could we just reuse an intermediate from our existing PKI as the replacement CA? We bring the server cert for a Claude Enterprise MCP tunnel.**

No. When you replace the certificate authority (CA) of a server certificate you supplied, the new one is a self-signed root CA, and you dedicate it to the tunnel. Create it in your own certificate system, and confirm that it meets all of the tunnel's CA certificate requirements, not just some. Save its certificate as `ca.crt`, and keep that file in a new directory. Do this after recording the old CA's fingerprint. With the file ready, the next step is adding the new CA to the tunnel together with an Owner.